An observability lead at a shipping firm runs a collector that accepts traces on its own custom path, while deliveries go to the base address with `/v1/traces` added.

The `anthropic_beta_telemetry_destination` resource of the Anthropic Terraform provider (public beta) has `traces.endpoint_url` for this case. It is the full URL of the collector's traces endpoint, and the API posts traces to it exactly as given and appends nothing.

```terraform
endpoint_url = "https://gateway.example.com"
traces       = { endpoint_url = "https://gateway.example.com/otlp" }
```

The URL follows the same rules as the destination's top-level `endpoint_url`, such as using `https` and a hostname rather than an IP address, except that any path is allowed. It must have the same scheme, host and port as the destination's `endpoint_url`, so he can't point it at a different server. The limit is 2,048 characters.